**`400 scan_failed`**

`400 scan_failed` comes back from the Claude Enterprise Plugins API, while content scanning is on, when you try to serve a version whose `content_scan` is `completed` with `assessment` `fail` or `unknown`, or `errored` with any `reason` except `scan_unavailable`. Such a version is also withheld from members. The `scan_unavailable` case differs: the response does not show whether the plugin is withheld, and a serve request checks the scan again. That check determines the response, which is `400 scan_failed` if the scan could not run or `503` if the result is still unavailable.